Senior developers at a media company spend their weeks deleting unused functions and tuning slow database calls, and their manager would prefer them to decide where the platform goes next. The example maturity model in Anthropic's code modernization playbook describes that division of labor at Optimized, the highest of its four levels. At the Optimized level, modernization is continuous and happens in the background; the playbook's examples are removing dead code, optimizing queries and refactoring to modern frameworks. When regulations change, AI automatically generates compliance updates. The playbook sums up the roles this way: "Humans focus on strategy while AI handles routine transformations." The chores on her team's list are among the named background activities, so at this level they would fall to AI while the developers take strategy.